Three to five business days after period end, written T+3 to T+5, is the typical window for finishing account reconciliations. The requirement behind that range is to complete the work within the deadline on the close calendar. This guidance appears under the name "Timeliness" among the eight best practices in the reconciliation skill, part of the finance plugin in Anthropic's knowledge-work-plugins GitHub repository.